**The `skills` key: marketplace entry versus manifest**

`skills` behaves differently in a Claude Code plugin depending on where it is written. In the plugin's manifest, `plugin.json`, it adds to the default `skills/` directory. In a marketplace entry whose `source` is the marketplace root, a list of specific `skills` subdirectories restricts loading: those subdirectories are the only ones that load, and Claude Code doesn't scan the plugin's default `skills/` directory. The restricting behavior is tied to that condition on the entry's `source`.